A product manager at an online retailer is scoping a project that connects her company's tools to Zoom's virtual agent, and she wants to know how its API permissions are organised. The answer is in the granular OAuth scopes reference in the oauth skill of the partner-built Zoom plugin, part of anthropics/knowledge-work-plugins, which lists the scope strings for each Zoom API endpoint. Zoom Virtual Agent (ZVA) scopes all start with `zva:` and fall into two groups, Knowledge Management and Report. One example from each:

```
Knowledge Management   zva:read:km_article
Report                 zva:read:list_engagements:admin
```

The reference lists `:master` forms for some other Zoom products, such as the Conference Room Connector, but none for ZVA. Her estimate therefore covers only two groups and leaves `:master` scopes out.